**Q: My understanding is that every TRES Finance setting is org-wide, so Ethereum and Arbitrum always share the same configuration. Is that right?**

No. The tres-settings-management skill in the TRES Finance plugin for Claude Code describes two levels of settings. Organization Settings do apply to the entire org. They cover how cost basis is calculated, which features are enabled, ERP behavior, pricing sources and commit scheduling, among other things.

Platform Settings work differently. They apply per platform, such as Ethereum or Arbitrum, and optionally per wallet. Commit strategy, sync date boundaries, balance diff and asset filtering sit at this level, so Ethereum and Arbitrum can be configured separately, and a single wallet can have its own values too.